**What does "not eligible" mean in the error body from my bucket registration?**

*I'm new here and followed the example closely, so I don't know what to fix.*

When a Claude Admin API request to register a bucket fails and `error.details.error_code` holds `organization_not_eligible`, customer-owned storage isn't available to your organization. Customer-owned storage is the Enterprise Frontier Safeguards (EFS, in beta) feature that keeps a workspace's Sealed Safety Data in a bucket in your own cloud account. The code describes the organization, so following the example closely doesn't prevent it. Keep it apart from two other registration failures: an organization that can send the requests but lacks Anthropic's approval is told to contact its Anthropic account team, and a bucket that's already registered is refused as a repeat.